# Postmortem exercise: the detail pane with holes in it

This hypothetical postmortem concerns a web console built on Claude Managed Agents (beta). The console shows a multiagent session, where each agent works in a session thread of its own, and offers a detail pane per agent.

**Symptom 1: the pane lacked reasoning and tool calls.** The team had filled it by filtering the primary thread's stream, `/v1/sessions/{session_id}/events/stream`. That stream is a condensed view to which only critical events are proxied. An individual agent's reasoning and tool calls have to be streamed or listed from its thread, whose stream is `/v1/sessions/{session_id}/threads/{thread_id}/stream`.

**Symptom 2: subagent text never appeared progressively.** The console set `event_deltas[]`, the parameter that previews text during generation, on the session-level connection only. Previews cover just the thread that a connection reads, so nothing from a child thread is ever previewed there. The thread stream takes the same parameter, and the fix was one thread-stream connection for each subagent being watched.

**Symptom 3: panes opened late started mid-conversation.** Thread streams deliver no earlier events. Past activity comes from listing the thread's events.

**Symptom 4: threads of workflow runs lost their first event.** A workflow run is the server executing a program that the primary thread's agent wrote, and it creates threads too. The console listed a run thread's events as soon as `session.thread_created` arrived and connected to the stream afterward. The list can be empty at that moment, because the server writes the thread's first event later, and an event written before the connection opened was not replayed.

**Corrective order for run threads:**

1. Connect to the thread's stream.
2. List the thread's events.
3. Discard every streamed event whose `id` was already in the list.